**`SessionStart` plus `CwdChanged` with `CLAUDE_ENV_FILE` (Claude Code)**

`SessionStart` and `CwdChanged` hooks, used as a pair, keep directory-specific environment variables current in Claude Code. The `SessionStart` hook loads the variables for the directory where Claude Code is launched, and the `CwdChanged` hook reloads them each time Claude changes directory. Both write to `CLAUDE_ENV_FILE`, which Claude Code runs as a script preamble before each Bash command. The pair is needed because Claude's Bash tool does not, on its own, pick up the per-directory changes that tools like direnv make automatically in a shell.